# Design note: how the Spring AI Java MCP weather server is assembled

**Approach.** The Java quickstart server for the Model Context Protocol (MCP) relies on Spring AI MCP auto-configuration and the Spring AI MCP Server Boot Starter. It is a demo of that approach. Manual construction of sync and async servers is a separate path, described in the MCP Java SDK documentation at https://java.sdk.modelcontextprotocol.io/.

**Dependencies.** The build declares two artifacts, `org.springframework.ai:spring-ai-starter-mcp-server` and `org.springframework:spring-web`. A Gradle build lists them like this, and a Maven build gives the same coordinates as groupId and artifactId:

```groovy
dependencies {
  implementation "org.springframework.ai:spring-ai-starter-mcp-server"
  implementation "org.springframework:spring-web"
}
```

**Classes.** Two classes carry the design. `WeatherService` contains the tools, meaning the functions a language model can call with user approval, each written as a method annotated with Spring AI's `@Tool`. `McpServerApplication` is the Spring Boot application class that starts the program, and it is marked `@SpringBootApplication`.

**Registration.** Because `WeatherService` is annotated with `@Service`, it is registered in the application context automatically. The application class declares a bean that uses `MethodToolCallbackProvider` to convert the `@Tool` methods into actionable callbacks, and the auto-configuration registers the tools with the MCP server.

```java
@SpringBootApplication
public class McpServerApplication {

	public static void main(String[] args) {
		SpringApplication.run(McpServerApplication.class, args);
	}

	@Bean
	public ToolCallbackProvider weatherTools(WeatherService weatherService) {
		return  MethodToolCallbackProvider.builder().toolObjects(weatherService).build();
	}
}
```